An operations lead at a furniture retailer receives tens of thousands of customer emails each week. Every message needs a category, such as delivery, refund or damaged item, along with a two-line digest for the support agent. Each job is simple, but the volume makes the cost per message matter a great deal.

Anthropic built Claude Haiku 5.5 (`claude-haiku-5-5`) for this kind of load: high-volume, cost-sensitive work. The examples Anthropic gives are summaries, classification, database queries and subagent tasks, the last meaning pieces of work handed off to a helper agent within a larger agent system.

The retailer's job lines up with two of those examples directly. Sorting emails into categories is classification, and writing the short digests is summarization, so the lead chooses Claude Haiku 5.5 for both steps.